**Forum thread: would an access token get past the sandbox restriction?**

**Question.** My agent runs on Claude Managed Agents (beta) in a cloud sandbox with `limited` networking. A script in the sandbox uses an API key from our analytics team's Claude organization, which isn't the organization running the session. It reads a session and later deletes a memory store. I've heard the Claude API rejects some calls from these sandboxes. Can I dodge that by using an access token? Or by using a credential from the organization that runs the session?

**Accepted answer.** Neither idea is a safe fix.

Start with how rejection is decided. The API looks at what the call does and at which Claude organization owns the API key: the session's organization (the one running the session, every workspace included) or another one. If you haven't set the analytics organization up as trusted, its key counts as another organization's. With such a key, reading a session fails and deleting a memory store fails as well, so both of your calls are affected.

On access tokens: changing the credential type doesn't reliably help. Claude API access tokens and other Claude credentials can fail on the restricted calls too.

On borrowing from the session's organization: don't. Anthropic warns against replacing another organization's key with an API key or access token from the session's organization.

The supported route is to find the affected calls and move them out of the sandbox. If one of them can't leave, check whether you can trust the organization that owns its credential.